**Q: Our agent reads whatever links users paste in. How do we stop one enormous document from eating the token budget?**

Use the `max_content_tokens` parameter of the web fetch tool on the Claude API. It puts a limit on fetched content, which guards against accidentally pulling in something large enough to consume an excessive number of tokens. The limit matters because web fetch has no fee of its own: its whole cost is the standard token price of the content that enters the conversation context. Choose the value from your use case and your budget. For a sense of scale, an average 10 kB webpage is about 2,500 tokens, while a 500 kB research paper PDF is about 125,000 tokens.